Fetch, render, install: that order holds for a Kubernetes deployment of MCP tunnels (Claude Platform, research preview) regardless of how credentials are provisioned. The defaults are first written to `values.yaml` by `helm show values`. After edits, `helm template` produces `rendered.yaml`, which the operator reviews before anything reaches the cluster. Then `helm install` deploys the stack. All three steps carry `--version 2.1.0`, and programmatic and manual installs alike point them at one chart location, `oci://us-docker.pkg.dev/anthropic-public-registry/charts/mcp-tunnel`.